**`context.suggestions` and "always allow" in the Python Claude Agent SDK**

`context.suggestions` holds the proposed `PermissionUpdate` entries passed to `can_use_tool`, the Python callback that answers Claude's tool approval requests. The "always allow" pattern filters them for the `localSettings` destination and returns the result in `updated_permissions`. That destination writes the rule to `.claude/settings.local.json`, so future sessions skip the prompt for matching calls. The pattern requires `claude-agent-sdk` 0.1.80 or later.

```python
persist = [s for s in context.suggestions if s.destination == "localSettings"]
return PermissionResultAllow(updated_input=input_data, updated_permissions=persist)
```